A trace file, stored at `traces/<id>_rep<k>.json`, records the full conversation for one case of a Claude app eval created through `/claude-api build-eval`. Its format is a JSON list of turns. Every turn carries a `role` (`system`, `user`, `assistant`, `tool_call` or `tool_result`) and `content`, while `thinking`, `name` and `attachments` are optional. This trace shows a trading assistant looking up a stock price:

```json
[
  {"role": "system", "content": "You are a helpful trading assistant."},
  {"role": "user", "content": "What's AAPL trading at?"},
  {"role": "tool_call", "name": "get_quote",
   "content": "{\n  \"symbol\": \"AAPL\"\n}",
   "thinking": "Need the current price."},
  {"role": "tool_result", "content": "{\"price\": 187.42}"},
  {"role": "assistant", "content": "AAPL is trading at $187.42."}
]
```